# Availability conditions of Claude Code commands

Several Claude Code commands depend on where the session runs, which provider serves it, or which version is installed. Five commands illustrate the kinds of condition.

*Surface and plan.* The bundled skill `/motion [brief]` turns a brief into a new animation, delivered as a Claude Motion artifact. It runs in local sessions in the Desktop app and in Anthropic-hosted cloud sessions, and not in the terminal or IDE extensions. It needs v2.1.323 or later and a Team or Enterprise account where the Motion template is available.

*Local machine.* `/insights` builds an HTML report from recent sessions on this machine, covering the projects you work in, how you use Claude Code, where things go wrong, and features to try. Cloud sessions do not have it.

*Git host.* `/install-github-app` installs the Claude GitHub App for a repository and accepts only github.com repositories. A remote on gitlab.com or bitbucket.org produces a notice and an exit. GitLab CI/CD is the route for running Claude Code from GitLab pipelines.

*Provider.* `/import` brings instruction files, MCP servers, commands, subagents, and skills over from OpenAI Codex, Google Gemini CLI, or Cursor (Cursor from v2.1.265). It is absent on Amazon Bedrock, Google Cloud's Agent Platform, Microsoft Foundry, and Claude Platform on AWS, through a Claude apps gateway, and with feature-flag fetching off.

*Session feature.* `/list-agents`, also `/peers`, names the subagents, agent team teammates, and other sessions Claude can message. Cross-session messaging must be enabled. Teammate rows and the opening line with the session's own name require v2.1.239 or later.